**Sending Claude Code tool events to an audit service**

Suppose a team wants its audit service to hear about tool calls after they have executed, with each request authenticated by a token kept in an environment variable. In Claude Code the matching event is `PostToolUse`, the token goes into an `Authorization` header as `$MY_TOKEN`, and the variable's name goes into `allowedEnvVars` so that it resolves instead of staying empty. The handler that ties these together is an HTTP hook:

```json
{"hooks": {"PostToolUse": [{"hooks": [{"type": "http", "url": "https://hooks.example.com/tool-use", "headers": {"Authorization": "Bearer $MY_TOKEN"}, "allowedEnvVars": ["MY_TOKEN"]}]}]}}
```